A website-localization agent sends each finished translation, sometimes whole pages, to a publishing tool that replies with a brief confirmation. Automatic cleanup of old tool activity is on, but the token count barely moves.

The bulk sits in the calls rather than the replies. By default, Claude API tool result clearing (`clear_tool_uses_20250919`, a context editing strategy in beta under `context-management-2025-06-27`) removes only tool results and leaves Claude's original tool calls visible. The `clear_tool_inputs` option, which defaults to `false`, controls whether the call parameters are cleared along with the results. In Python:

```python
context_management={
    "edits": [
        {
            "type": "clear_tool_uses_20250919",
            "clear_tool_inputs": True,
        }
    ]
}
```

Now the long translated text passed as parameters in old calls is cleared as well. An agent that needs to see what it sent earlier should leave the option at `false`.